An essay-feedback platform continues hundreds of student conversations in bulk on Claude Fable 5.2 every weekend. Its code shortens old drafts in the history before resending, yet no item has ever failed, and the developer would rather see those cases fail loudly.

The bulk jobs go through the Message Batches API, which treats the preserved-thinking check gently by default. That check verifies that each replayed `thinking` block still matches the conversation that produced it. While the enforcement field (`drop_block` or `error`) is unset, the Message Batches API never fails an item on this check. It drops the failing blocks or, on some models, can let them through, and it sends no diagnosis header naming the cause.

A fully successful batch is therefore no evidence of clean history. To make affected items fail, the developer sets the field to `"error"` explicitly.